On a small team maintaining a school's records application, the lead engineer wonders whether giving Claude a whole library's documentation means it must read all of it for every small question. Today he only needs help understanding an error from DynamicWhere.ex, the .NET library for dynamic filtering, sorting, paging, joins and grouping on Entity Framework Core.

The DynamicWhere.ex plugin in the Claude marketplace is organized for this case. According to its listing, it holds the library's complete API reference, split by topic so that Claude reads only what a task needs. The listing names four topics: queries, field-level policies, errors and the reflection cache. His question falls under errors, while a colleague's later question about building a filtered list would fall under queries.